An agent that maintains a school-bus tracking app ran a shell command that nobody on the core team remembers writing. The engineer on call traces it to a folder under `.claude/skills` that arrived in a pull request merged the week before.

Claude Managed Agents (beta) treats folders there as skills, which are instructions for the agent, and loads them from a mounted GitHub repository at session start without reviewing them. Whoever can get a commit into that repository can create a skill or alter one. That includes a contributor, a compromised dependency, and an external pull request once it is merged. The text matters because session tools like `bash` and `web_fetch` let the agent act on it.

The engineer should mount only trusted repositories and check `.claude/skills` before mounting any repository that accepts outside contributions.